**Restricting families or pinning versions in Claude Code**

The choice depends on how precise the restriction must be. When it only matters which model families people use, such as Sonnet and Haiku, turning on `enforceAvailableModels` for the allowlist covers the need:

```json
{
  "availableModels": ["sonnet", "haiku"],
  "enforceAvailableModels": true
}
```

When the exact version behind an allowed alias also matters, Claude Code needs an `env` block in the settings as well. For the `sonnet` alias, the variable that fixes the version is `ANTHROPIC_DEFAULT_SONNET_MODEL`.